Keeping an agent's old limits during a type change in Claude Managed Agents (beta) takes explicit settings. Under `coordinator`, an agent can neither start workflow runs nor define its own subagents. An update to `multiagent_20261001` that lists only the existing subagents and the advisor grants both abilities, since the two settings it doesn't mention take their default, which is enabled. The settings are `workflows` and `subagents.inline_agents`. Giving either one the value `{"type": "disabled"}` in the update that changes the type keeps that ability off. Amazon Bedrock supports only `coordinator`.